# Incident review: why our nightly job never received fallback credit

**Background.** Our team runs `claude-sonnet-5-5` on the Claude API with fallback credit, a beta in which a refusal can return `stop_details.fallback_credit_token` for a retry on a fallback model to redeem. A week of logs showed almost no credited retries.

**Finding 1: the nightly job runs as a batch.** A request that belongs to a batch never gets a token. On those refusals, `fallback_credit_token` and `fallback_has_prefill_claim` were both `null`. The same result follows when the model doesn't support fallback credit, when the refusal comes after a tool call that didn't match our schema, and when the request turns on `resumption`, where the path is to resume on another model.

**Finding 2: some tokens credited nothing.** A token needs either cache reads or output that another model can continue. Our short interactive prompts read nothing from the cache, so their tokens came from partial output alone. Such a token lets the retry continue the response, and it credits nothing.

**Finding 3: the streaming client looked too early.** Both token fields arrive in the final `message_delta` event. The client also discarded refusals from the retry itself, although a refused retry can return a new token.

**Finding 4: we couldn't see outcomes.** We sent `fallback-credit-2026-06-01`. It returns the token fields, as do `fallback-credit-2026-07-01`, `server-side-fallback-2026-07-01` and `server-side-fallback-2026-06-01`. Only `fallback-credit-2026-07-01` provides the object form and the outcome object, `usage.fallback_credit`.

**Actions.** Exclude batch traffic from credit forecasts. Read `stop_details` from the last `message_delta`, on retries too. Move to `fallback-credit-2026-07-01`. The rollout can be gradual, because the first request and the retry each need one of the four betas but don't need the same one.